`$client->messages->create()` is the method in the Anthropic SDK for PHP that sends a message to Claude through the Claude API, where `$client` is an `Anthropic\Client` instance. It is called with PHP named arguments written in camelCase, such as `maxTokens`, together with `messages` and `model`:

```php
use Anthropic\Messages\Model;

$message = $client->messages->create(
  maxTokens: 1024,
  messages: [['role' => 'user', 'content' => 'Hello, Claude']],
  model: Model::CLAUDE_OPUS_5_6,
);
```

The call returns a message object that holds the reply.